Adding another kind of notification to an existing organization webhook endpoint (Claude API beta) is done by updating the endpoint, since it receives the event types listed for it at creation or update. An endpoint set up for encryption key events, for example, can be updated to list customer-owned storage events as well. The field holding that list is `enabled_events`. For types outside the user profile (not currently sent), encryption key, and storage groups, look up that field in the API reference for creating an endpoint.